# Reference card: four ways to call the Messages API from the Anthropic TypeScript SDK

`client.messages.create()` returns an `APIPromise`, as most SDK methods do. That promise has two methods for reaching the raw `fetch()` `Response`, and both throw an `APIError` when the status is an error.

| Call | Result | Body |
|---|---|---|
| `create(params).asResponse()` | Raw `Response`, once a successful response's headers arrive | Unread, for your own parsing or streaming logic |
| `create(params).withResponse()` | Object with `data` and `response` | Read and parsed before it returns |
| `create()` with `stream: true`, then `.withResponse()` | Same two fields | Unread; `data` is the stream |
| `client.messages.stream()` | A stream helper, not an `APIPromise` | `finalMessage()` gives the complete message |

The second row lets one call supply both a header and the content:

```typescript
const { data, response } = await client.messages
  .create({
    max_tokens: 1024,
    messages: [{ role: "user", content: "Hello, Claude" }],
    model: "claude-opus-5-6"
  })
  .withResponse();
console.log(response.headers.get("X-My-Header"));
console.log(data.content);
```

File downloads behave like the third row: `.withResponse()` doesn't read the body first, and `data` is the unread `Response`.

Rows three and four are the streaming choices for a long-running request. Pass `stream: true` when your code processes the events directly. Call `client.messages.stream()` and then `finalMessage()` when the whole message is what you want.

The fourth row has a limit. Since the helper isn't an `APIPromise`, `.asResponse()` can't be called on it. Its response headers are available by calling `.withResponse()` on the stream itself.